**Q: What's the difference between "Not covered" and "Not available" for a Claude Code or Cowork feature? They sound the same to me.**

They're two of the three values in the "Coverage under your BAA" column, which describes a Claude Enterprise organization with the HIPAA configuration applied (the setting that brings local-mode Claude Code and Cowork under the Business Associate Agreement, or BAA).

- **Covered:** the BAA covers the feature, so members can process protected health information (PHI) with it.
- **Not covered:** members can use the feature, either right away or after an Owner turns it on, but the BAA doesn't apply. PHI must stay out.
- **Not available:** the feature can't be used while the HIPAA configuration is applied, so the coverage question doesn't come up.